Clients speaking the 2026-07-28 revision of the Model Context Protocol (MCP) and clients from the 2025 era can both be served by one server factory, with no sessions for either group. A remote server built on v2 of the MCP TypeScript SDK gets this behaviour by passing its factory, the function that creates the `McpServer`, to `createMcpHandler`, exported from `@modelcontextprotocol/server`.

```typescript
import { createMcpHandler } from "@modelcontextprotocol/server";

const handler = createMcpHandler(createServer);
```